Naming an app and proving to be that app are separate matters at Anthropic's authorization server, `auth.claude.com`. For Linked billing (beta), the naming is done by a public client ID, present on all requests, even the one that sends a customer to approve. Proof of origin comes from a JWT with a brief life, obtained by the back end from the developer's own identity provider and usable by an interceptor up to its expiry. That token is known as the client assertion.